**Worked example: sections 1 to 4 of a Rebalance Rationale Memo**

This hypothetical case follows the first four sections of the Rebalance Rationale Memo template in Anthropic's Claude for Financial Advisors plugin. A household's allocation has moved outside the bands in its investment policy statement (IPS) after market movement. The advisor has asked for a memo but has not yet explained the reasoning behind the trades.

**Client Objective & IPS Reference.** The draft records the stated objective or risk profile, such as "Moderate Growth, 70/30, ±5% bands", along with the IPS date and the last review date. The governing reference for the figures is copied under exactly the label that the drift analysis's Data Note uses.

**Trigger for Action.** The box for "Allocation drift beyond IPS bands" is ticked. The other four stay empty in this case: cash to deploy or a withdrawal to fund, a tax-loss harvesting opportunity, a model change or strategy update, and a client-directed request. The details line states what drifted, by how much, and why, which here is market movement.

**Adjustments & Rationale.** Each row gives the account, action, security and amount. "What it addresses" is taken from the draft plan. Because the advisor has not said in the conversation why the trades serve the client's interest, the template calls for "— advisor to complete" in the rationale column.

**Tax & Cost Considerations.** The line on rebalancing tax-advantaged accounts first takes one of two answers: yes, or the household has none. The draft then lists estimated short-term and long-term realized gains or losses, a yes or no with notes on whether a wash sale check covered the household's accounts, and transaction costs.